**Precondition gate on a judgment rule**

A precondition gate is an extra assertion that a judgment rule checks along with its model-judged field. In the Claude Cookbook guide "Content policy enforcement with Claude", the synthetic under-25 rule gates on `people_depicted`. A creative with no people then evaluates clear, instead of every landscape shot going to review.

```json
{"all": [
  {"field": "people_depicted", "op": "eq", "value": true},
  {"field": "depicted_person_apparent_under_25", "op": "eq", "value": true}
]}
```